To match a Claude Academy enrollment to a person, a client of the Claude API reads an `email_address` such as `user@example.com` and a `user_id` such as `user_01WxYzAbCdEfGhJkMnPqRsTu`. Those fields belong to an object whose `type` is `user_actor`, and since more types may be added, code should confirm the `type` first. The object is `actor`, present on every enrollment returned by the beta List Academy Enrollments endpoint (`GET /v1/organizations/academy/enrollments`). Calling it requires a Claude Enterprise organization and an Admin API key with `read:academy`; Claude Platform (Claude Console) organizations and HIPAA-readiness-enabled organizations are not supported.